While reading logs from a flashcard app, a developer finds that a save failed with the message "Could not store card: see https://example.com/verbs". Claude had written that address into the card itself, and the app's tool quoted it back. Afterward, the Claude API's web fetch tool opened the page without objection.

This is the default behavior. A URL found only in Claude's output is not fetchable, but results from client-side tools (tools the application runs) are an allowed origin even when they repeat Claude's text. An error quoting its input, a command printing its input, and the output of code Claude wrote all count. The optional `url_sources` parameter can switch those results off:

```json
{
  "type": "web_fetch_20250910",
  "name": "web_fetch",
  "url_sources": { "client_tool_results": { "type": "none" } }
}
```

An `"except"` filter that names particular tools is the narrower alternative.